**Finding the biggest spenders for the month**

Hana, a finance analyst at a logistics company, wants to know which employees drove September's Claude spend. On a Claude Enterprise plan, `GET /v1/organizations/analytics/user_cost_report` (Get Per-User Cost) answers this, given an API key with the `read:analytics` scope.

The response holds a `data` array of rows, ranked by the `order_by` metric (default `amount`) in the `order` direction (default `desc`). Each user gets one row unless `group_by[]` or `bucket_width` splits that user's cost across several. Rows split out by `cost_type` or `token_type` stay adjacent and are ranked as one unit, so Hana can read one person's cost components together.

```bash
curl -G https://api.anthropic.com/v1/organizations/analytics/user_cost_report \
    -H 'anthropic-version: 2026-10-21' \
    -H "Authorization: Bearer $ANTHROPIC_API_KEY" \
    -d 'starting_at=2026-09-01T00:00:00Z' \
    -d 'order_by=amount' \
    -d 'order=desc' \
    -d 'group_by[]=cost_type'
```

This endpoint is legacy. New integrations should use `GET /v1/organizations/analytics/cost` in the Usage and Cost Analytics API.